**`redirectPort` in `bootstrapOidc`**

`redirectPort` is an integer attribute of Claude Desktop's `bootstrapOidc` object (since 1.10628.0), which configures OpenID Connect sign-in to a bootstrap server. It fixes the loopback port for the sign-in redirect; when unset, the app uses a free port each time. Entra ID accepts any loopback port, so leave it unset there. Set it for a provider that requires an exact port match, such as Okta, and register this redirect URI at the provider:

```
http://127.0.0.1:<port>/callback
```

If `redirectHost` is `localhost`, register `http://localhost:<port>/callback` instead.